**Picking up after the server loses the thread**

The server can no longer extend your conversation, so your local history takes over. Clean it first: delete cache breakpoints from older messages, leaving one `cache_control` on the last block if you mark messages by hand, so no more than 4 are sent. Drop a response whose stop was `schema_enforcement_failed`. Send the rest with `system` and `tools` as a new create request, then use the returned `id` as `previous_message_id`. This procedure is the replay that follows `thread_not_found` on Claude API message threads (beta).